# Pre-Launch Checklist: Security Questions for Claude's Web Fetch Tool

Work through these questions before shipping an application that gives Claude the web fetch tool, which retrieves webpages and PDFs by URL. The concern is data exfiltration, meaning data leaving the application through a fetch.

**1. Does untrusted input meet sensitive data?** That combination is where enabling web fetch is hazardous. Use the tool only when the environment is trusted or the data is non-sensitive.

**2. Where can fetchable URLs enter the conversation?** Three places qualify:
- messages from the user,
- results returned by client-side tools (tools that your application runs),
- earlier web search or web fetch results.

A URL found nowhere except in Claude's own output cannot be fetched.

**3. Do any URLs look as if they hold secrets?** Web fetch refuses a URL that appears to contain a credential, for example an API key or a password. The refusal is lifted only when that credential appears in the system prompt or in the text of a user message.

**4. Have you treated those rules as complete protection?** They are not. They lower the exfiltration risk and leave a residual amount to be weighed carefully.

**5. Which further controls fit?** Consider each of these when exfiltration is a concern:
- `allowed_domains` keeps fetches on domains known to be safe.
- `url_sources` can remove client-side tool results from the list in question 2.
- `max_uses` limits how many fetches one turn can make.
- Disabling web fetch entirely is also an option.

**6. Do you resume turns?** With Resumable Messages, a beta feature, a turn that you resume with a resumption token can make more fetches than `max_uses` specifies.